Chat history, memory notes, uploaded skills, connector registrations, and settings all disappear when the Claude add-in's data is deleted from a device, and the loss covers each Claude for M365 add-in sharing that storage. Clearing the Office add-in cache on Windows, whether done by the user or an administrator, is one such deletion. It also wipes a saved permission mode. This is the cost of removing one stored approval that Claude for Outlook has no setting to reset: the "Always allow" choice made for a connector.